# Worked example: what may this agent spawn?

Suppose an engineer uses the Anthropic Terraform provider, which is in public beta, to read agents through the `anthropic_beta_agents` data source. For one agent, the question is which other agents it can spawn as session threads under the `multiagent_20261001` configuration. The answer comes from following the schema down from `subagents`, the setting for whether the agent can spawn session threads.

The first stop is this block:

```
items.multiagent.multiagent_20261001.subagents.enabled
```

It has two read-only attributes, one for each kind of agent that the schema distinguishes. Inline agents are not saved. Predefined agents are saved agents, each resolved to a specific version. The workflow settings of `multiagent_20261001` use the same two kinds.

The engineer opens `inline_agents` first. It reports whether the agent can define inline agents when it spawns session threads. Beneath it are two nested attributes, `disabled` and `enabled`, and neither lists any attributes of its own:

```
...subagents.enabled.inline_agents.disabled
...subagents.enabled.inline_agents.enabled
```

No agent ids appear on this branch. The engineer therefore moves to `predefined_agents`, an Attributes List of the saved agents that this agent can spawn as session threads. Each entry has two fields, `id` (String) and `version` (Number):

```
...subagents.enabled.predefined_agents.id
...subagents.enabled.predefined_agents.version
```

The result has two parts. `predefined_agents` supplies the saved agents by id and resolved version number, and `inline_agents` supplies whether unsaved agents can be defined at spawn time.